**Q: I pasted an exception name from our Kotlin-adjacent Java service into a .NET project, added the `using`, and the compiler can't find `AnthropicIoException`. Was it removed?**

The C# class is spelled with a capital O: `AnthropicIOException`. The Anthropic Java SDK spells it `AnthropicIoException`, and the capitalization of "Io" versus "IO" is the only difference between the two names.

Both represent a network failure while calling the Claude API. The other SDKs use "connection" wording for the same situation: `APIConnectionError` in Python, TypeScript and Ruby, and `APIConnectionException` in PHP. Network failures fall in the retryable category along with 429 and statuses of 500 or higher, so give the class its own clause instead of grouping it with non-retryable 4xx errors.